The chart is finished, but the report is still blank. Noor, a master's student, explored her survey CSV in the Claude app and found a link between attendance and GPA. She is unsure how firmly to state it, and her drafts swing between overconfident and vague.

In the same conversation, she can ask Claude to write up what the chart showed:

```
Write the paragraph about attendance and GPA for my report, based on what the chart shows. Flag where I should hedge.
```

Claude writes the paragraph from the charted results and includes where to hedge, meaning the places where a claim should be softened. Noor then edits from that draft. Hedging matters because a strong correlation may be real, a confound or a quirk of the sample, and she is the one who decides which claims stand. The edited paragraph is what she brings to her committee.